**Is gold-plating a known habit of certain Claude models, or is my prompt just bad? I'm on Claude Opus 4.5.**

It's a known tendency. Claude Opus 4.5 and Claude Opus 4.6 both tend to overengineer, and it shows up in three ways: creating extra files, adding abstractions that aren't necessary, and building in flexibility that nobody requested.

The remedy is still in the prompt. When you see this behavior, add specific guidance that keeps solutions minimal. Anthropic's sample prompt for the problem begins, "Avoid over-engineering. Only make changes that are directly requested or clearly necessary," and continues with concrete rules on scope, documentation, defensive coding, and abstractions. Spell out what you don't want in those areas rather than leaving it implied.